# What an absent `thinking` field means on each Claude model

Leaving a parameter out of a request still selects a behavior, and for `thinking` in the Claude Messages API (`messages/create`) that behavior depends on the model. When present, the field takes a `type` of `"adaptive"`, `"disabled"`, `"between_tools"` or `"enabled"`. Adaptive thinking lets Claude determine whether to think and how much, and it allows the optional fields `display` and `block_binding` (the latter a beta).

**Silence means adaptive.** Claude Mythos Preview is an example of a model that thinks by default. On any such model, `{"type": "adaptive"}` and an omitted field are equivalent for behavior and for caching. Mythos Preview also accepts `"enabled"`, the extended thinking mode that uses a token budget, but `"adaptive"` is preferred wherever both work. Thinking cannot be switched off on it, since `"disabled"` returns a 400 error.

**Silence means off, and adaptive is available.** Claude Opus 4.8, Opus 4.7, Opus 4.6 and Sonnet 4.6 do not think until asked. All four accept `"adaptive"` and `"disabled"`. They split on `"enabled"`: Opus 4.8 and Opus 4.7 answer with a 400 error, whereas Opus 4.6 and Sonnet 4.6 still run it as deprecated extended thinking.

```json
{
  "model": "claude-opus-4-7",
  "thinking": {"type": "adaptive"}
}
```

Here the field changes the outcome, because Claude Opus 4.7 would not think without it.

**Silence means off, and adaptive is rejected.** Claude Opus 4.5 and Claude Haiku 4.5 return a 400 error for `"adaptive"`. They accept `"disabled"`, and they think only through `"enabled"` with the required `budget_tokens`.